**Keeping Claude's commands inside the Claude Code sandbox**

To stop Claude from stepping outside a running sandbox, Claude Code has to disregard the `dangerouslyDisableSandbox` retry parameter. Once it does, commands that Claude runs stay sandboxed unless they match the `sandbox.excludedCommands` list, which names commands that run outside the sandbox. The value that produces this behavior is `false` for `sandbox.allowUnsandboxedCommands`. It works when the effective `false` comes from managed settings, `--settings`, or user settings, and by default when it comes from a project or local settings file too.

```json
{
  "sandbox": {
    "enabled": true,
    "allowUnsandboxedCommands": false
  }
}
```